# Glossary: the blocks and fields of Claude API tool search

Tool search lets Claude look up tools in a large catalog and load only the ones it needs. It comes in a regex variant and a BM25 variant, both available on Claude 4.5 and later models. The terms below appear in its responses.

**`server_tool_use`.** The content block that records Claude's search call. Anthropic's servers carry out the search, and the block's ID looks like `srvtoolu_01ABC123`. An application must never answer that `srvtoolu_...` ID with a `tool_result`.

**`limit`.** An optional integer in the search input, valid from 1 to 10,000, that sets the maximum number of matches returned. Without it, a search returns at most 5 tools. Claude supplies the value, as in `{"pattern": "weather", "limit": 10}`.

**`tool_search_tool_result`.** The block that carries the outcome of the search. It points back to the search call through `tool_use_id` and wraps a nested `tool_search_tool_search_result` object. It belongs in the message history exactly as received:

```json
{
  "type": "tool_search_tool_result",
  "tool_use_id": "srvtoolu_01ABC123",
  "content": {
    "type": "tool_search_tool_search_result",
    "tool_references": [{ "type": "tool_reference", "tool_name": "get_weather" }]
  }
}
```

**`tool_references`.** The array inside the nested object, holding one `tool_reference` for each discovered tool.

**`tool_reference`.** A pointer that names a discovered tool in `tool_name`. The API appends it inline in the conversation and expands it into the complete definition before Claude sees it. The developer writes no expansion code, provided that every matching definition is present in the `tools` parameter.

**Deferred tool.** A tool whose definition has `defer_loading: true`. The API keeps deferred tools out of the system-prompt prefix, so they reach Claude only by way of a `tool_reference`.